**What comes back after starting a dream on the Claude API**

Code that starts a dream, a job in the beta Claude Dreams API that reorganizes a memory store from past sessions, receives 14 JSON fields under HTTP status 200. Identity comes from `id` and `type` (`"dream"`). Timing is in `created_at`, `ended_at`, and `archived_at`. The request's settings are echoed in `inputs`, `instructions`, `model`, and `output_behavior`. Progress and results are in `status`, `outputs`, `session_id`, `error`, and `usage`. Together they make up the `BetaDream` object returned by `POST /v1/dreams`.